# `server_timeout_minutes` in Message Batches requests

`server_timeout_minutes` is the Messages API parameter for Server timeout, a beta feature of Claude Platform. It is not supported in the Message Batches API, which processes groups of Messages requests asynchronously. A batch request that includes `server_timeout_minutes` returns a validation error, and batch requests use the default server timeout.